An engineer sends Claude Sonnet 5.5 a crowded technical drawing, and an analyst sends it a chart packed with data series. Both get markedly more accurate readings when the application declares a tool for cropping, zooming, or running code on the picture. The engineer also needs the effort setting at `high` or above, since the tools don't help with drawings below that level. Neither has to design the tool from scratch, because a working definition is available in the crop tool recipe: https://platform.claude.com/cookbook/multimodal-crop-tool.